`enrolled_state` is a column of the `enrollment` table in the fraud-detection skill of Anthropic's anthropics/healthcare repository. It records the member's state of enrollment, taken from the payer's 834 enrollment feed or member master. The column has two routing jobs among the skill's deterministic detectors: it routes the state-excluded-provider checks run by detector D3, and it routes the state policy lookup used by detectors D4, D19 and D20.